**The authorization server route in an MCP tunnel**

The authorization server route is an MCP tunnel route that both OAuth methods in Claude Enterprise need, Tunnel OAuth configuration and split metadata alike. Its name combines with the tunnel domain, shown on the tunnel's page in claude.ai, to form a tunnel hostname. A route named `auth` produces a URL such as:

```text
https://auth.abc123.tunnel.anthropic.com
```

The URL has no port, and the route needs no connector. After the route is in place, complete only the method that you chose.